Three tools with "context" in their names, `load_context`, `read_context` and `read_context_file_page`, appear together with `download_document` and `bookmark_status` in the tool list of one Claude marketplace plugin. The same list also holds `find` and a range of `get_` and `list_` tools. The plugin is Ex Parte, the connector through which Ex Parte Enterprise users research U.S. patent litigation in Claude.